Twice now, Felix, a game developer, has left Claude Code working for the evening and discovered at dinner that nothing was happening. He wants a quick check to run before he walks out.

The check is to test his choice against whatever would stop it. For Remote Control, where Claude runs on his own machine and he steers from his phone, he confirms the computer will stay on and then opens the session in the Code tab of the Claude app.

For a cloud session, which runs in a cloud VM from a fresh clone of the repository, he runs `git status` and pushes whatever the task needs first. Then he starts the session with `claude --cloud` followed by a description of the task:

```
git status
claude --cloud "Add tests for the inventory module"
```